# Help desk ticket: "The agent console opens without asking me to log in"

**Reported:** A colleague browsed to the address of our self-hosted Claude Managed Agents server, and the console page loaded with no prompt. Is it misconfigured, and what else is open?

**Answer:** The behavior is expected. The console is a webpage that the server serves by default from the address and port that also handle API requests. Loading it takes no credential, so anyone who can reach that address sees the page. Doing anything in it is different: the person must first sign in through our identity provider. If we don't want the page served, the console can be turned off.

One other listener skips credentials entirely, the Prometheus metrics endpoint. It is off by default. Who can read it depends on how it was enabled:

- With `OTEL_METRICS_EXPORTER` set to `prometheus` and no address given, it listens on `localhost:9464`, and only the same machine can connect.
- Through the server Helm chart, it listens on port 9464 of each server pod. Anything with a route to a pod's address can connect unless a NetworkPolicy stops it.

**Follow-up question:** Can Anthropic look at our server log and tell us who opened the page?

**Answer:** It can't. Anthropic has no remote access to this server or to its log, so checking falls to us. Anthropic also has no credential for the server. It doesn't issue or hold any of the accepted ones, which are set or created by us, issued by our identity provider, or generated by the server.